**Q: Claude for Financial Services: what work does it cover, and who makes the calls?**

Anthropic lists five kinds of work that finance teams can do with Claude for Financial Services: due diligence, market research, competitive benchmarking, financial modeling with audit trails, and drafting investment memos and pitch decks. On the second question, Anthropic describes a fixed division of labor. In each case Claude does the assembly, and the finance professional keeps control of the judgment calls. For a pitch deck, for example, Claude puts together the analysis and formatting, while the banker decides on the narrative and the valuation.